The `supervisor-review-queue` skill in Anthropic's legal-clinic plugin (Claude for Law School Clinics) is optional. It is active only when the supervision style recorded in the clinic's configuration file is "formal review queue", and it stays dormant under any other style. That file is:

```
~/.claude/plugins/config/claude-for-legal/legal-clinic/CLAUDE.md
```

The formal queue is one of three supervision models. The plugin's cold-start interview asks the professor which model they want; the professor decides at setup and is free to change the choice later.